# Reference card: the status labels on extended thinking

Extended thinking (`thinking.type: "enabled"` with `budget_tokens` in a Messages API request) is a legacy Claude feature, and each supported model carries one of two labels on a given platform. A model may also be missing from a platform's list.

**Available**

- On the Claude API, this label goes to three models: Claude Mythos Preview, Claude Opus 4.5 and Claude Haiku 4.5.
- On Claude Platform on AWS, it goes to two: Claude Opus 4.5 and Claude Haiku 4.5. Amazon Bedrock (bedrock-runtime) has the same pair.

**Deprecated**

- Claude Opus 4.6 and Claude Sonnet 4.6 hold this label on the Claude API, which brings that platform's total to five models.
- They hold it on Claude Platform on AWS too, where requests can still use extended thinking with them.
- No platform gives these two models available status. Amazon Bedrock (bedrock-runtime), the Anthropic managed and Google managed forms of Claude Models on Google Cloud, and Microsoft Foundry hosted on Anthropic all mark them deprecated.

**Not listed**

- Claude Mythos Preview appears for extended thinking on the Claude API alone. A team on Claude Platform on AWS, either Amazon Bedrock offering, Google Cloud or Microsoft Foundry will not find it listed for the feature.
- Amazon Bedrock (the offering other than bedrock-runtime) and Microsoft Foundry hosted on Azure omit every model except Claude Haiku 4.5.

**Rejected**

- Claude 4.7 and later models do not support extended thinking and return a 400 error.

The available label does not amount to a recommendation for new work. Extended thinking suits a model that rejects adaptive thinking, or code that sets a budget and has yet to be migrated. Adaptive thinking is the choice for everything else, including any model that accepts both.